# Worked example: sizing a Zoom Video SDK gallery grid

This example applies the `GalleryView` class from the Zoom plugin's custom video guide (a partner-built Claude plugin) to a container 1200 pixels wide and 900 high. The core of its `updateLayout()` method is:

```javascript
const count = Math.min(this.participants.length, this.maxPerPage);
const cols = Math.ceil(Math.sqrt(count));
const rows = Math.ceil(count / cols);

const cellWidth = this.container.clientWidth / cols;
const cellHeight = this.container.clientHeight / rows;
```

**Ten participants.** The square root of 10 rounds up to 4 columns, and 10 / 4 rounds up to 3 rows. Cells measure 300 by 300. Positions come from `(index % cols) * cellWidth` and `Math.floor(index / cols) * cellHeight`, which places index 6 at x = 600, y = 300.

**One is removed.** `removeParticipant` triggers a fresh layout, as `addParticipant` does. Nine participants give a 3 by 3 grid of 400 by 300 cells.

**Thirty participants.** Because `maxPerPage` defaults to 25, `count` stops at 25 and the grid is 5 by 5, with 240 by 180 cells.

Each cell is drawn with `stream.renderVideo(element, userId, width, height, x, y, quality)`. Quality runs from 1 to 4, and gallery cells use 2. The guide's simpler layout example picks the same level for remote users: its `client.on('user-added', ...)` handler walks through the payload and renders only those with `user.bVideoOn` true, at a fixed 640x360 and quality 2. For the local user, that example goes higher. Once `stream.startVideo()` has run, it renders the ID from `client.getSessionInfo().userId` at 1280x720, offset 0,0 and quality 3.